**The Edit cloud environment dialog**

The **Edit cloud environment** dialog sets which domains a Claude Code cloud scheduled task (research preview) can reach from one of your own environments. Under **Network access**, select **Limited** and enter your domains in **Allowed domains**. Check **Allow package managers** to allow the default allowlist alongside them. Select **Full** instead for unrestricted access. Click **Save changes**, and the new policy applies from the next run. Organizations with the unified HIPAA configuration applied don't use these steps.